**Is there a way to see how much each skill in my organization got used on a particular day through the Claude API?**

Yes. The Claude API has a beta endpoint for this in its organization analytics group, called Get Skill Usage. You call it with a GET request:

```
GET /v1/organizations/analytics/skills
```

It reports usage broken down per skill, and the period it covers is a given day. Results come back with cursor-based pagination, which means a long list is split into pages and you use a cursor, a marker of your position in the results, to move from one page to the next. If your organization has many skills, plan for your code to follow the cursor across pages rather than assume a single response holds everything.